While comparing the instructions given to the planning sub-agent in an early round and a late one, a software engineer notices a long paragraph that appears only in the late one. The plan brief of `/math-proof:siege`, a skill in the math-proof plugin of anthropics/claude-plugins-official, contains a placeholder, `{ESC_WAVE}`. For round r it is empty when r < ESC_ROUND, and when r ≥ ESC_ROUND it holds the Escalation rule, which directs queries at the one statement the proof still lacks. The rule is conditional. It applies only while no complete written proof or refutation of the [GOAL] claim, the run's target, is in hand. Once one is, including a proved missing statement that completes the chain, the audit rule and the shrunken wave take over, and the rule's items (a)–(c) are ignored.